While drawing an architecture diagram for a ferry operator, a developer sketches two separate boxes in Kubernetes: one for whatever connects out to Anthropic and one for whatever passes requests on to the timetable tools. The Helm chart for a Claude Enterprise MCP tunnel is laid out differently. Every pod contains both parts, the tunnel client and the proxy, and the chart applies one word, `gateway`, to the pods and to the proxy alike.

The pod count comes from `gateway.replicaCount`, which is 2 unless you change it, so a default install runs two tunnel clients. The limit across all installs of one tunnel is three clients. If the ferry operator later adds another install of the same tunnel next to a default one, that install's `values.yaml` needs a lower count:

```yaml
gateway:
  replicaCount: 1
```